**Ten retries, one unchanged refusal**

All afternoon, a developer at an online tutoring business has been resubmitting the same AWS account, hoping the rejection is a glitch. The business has a second organization, set up earlier for its test-prep brand.

The message in the Verification Portal, where cloud accounts are linked to Anthropic, is "This account is already linked somewhere else". Repeating the attempt won't change it, because an AWS account, Google Cloud project, or Azure subscription can be linked in just one place at a time.

His first step is to find out whether another of the company's organizations holds the link, and the test-prep organization is the obvious one to check. If the account should belong to the tutoring organization, he needs to contact the account team or Anthropic support to have it moved.